FreshTrak began as a pantry check-in system, and Mid-Ohio Food Collective rebuilt it with Claude into a platform that neighbors, the people seeking food assistance, use directly. Anthropic's case study describes a mobile app in which a neighbor can find food, create a profile and reserve a visit at participating pantries. The app also offers nutrition guidance, healthy recipes, health referrals and the other assistance a neighbor qualifies for.